A small newsroom's engineer runs a research agent that has to log every link it visits. The rule sits in a long list of written instructions, and he wants it followed on every run without exception.

The Outtake team faced the same design choice while building the Recon Agent, its cyber investigator built on Claude. Their lesson, in Anthropic's July 22, 2026 article, is that prompts provide flexibility when needed, while hardcoding where possible ensures stability. The method is to identify what the agent should do every time and make it part of the guardrails in the harness, the environment of memory, tools, skills and guardrails around the agent. "Pull these things out of the prompt and put them into the harness," said Jack Hayford, Outtake's agent platform engineering lead. The agent then stops thinking about that rule and has more context space and attention for areas where it can thrive.